Priya leads a four-person engineering team at a logistics startup. Her product manager wants AI features in three places: summarizing shipment notes, drafting customer replies and tagging invoices. Each developer has a favorite model from a different company, and Priya does not want the codebase to call three unrelated services.

While browsing the Claude Marketplace, she finds Ramp Router, listed as an "AI Router" that is "Powered by Claude." The listing sums the product up in one sentence: "Ramp Router helps businesses build with leading AI models through one endpoint." An endpoint is the address that an application sends its requests to. Priya's three features could all send their calls to Ramp Router's single endpoint and reach leading models from there. She adds the product to the shortlist for the team's next architecture meeting.